# Worked example: preparing a repository with Claude Code 2.1.327

A developer is setting up a project with Claude Code, Anthropic's agentic coding tool, on version 2.1.327. Four features of that release come up along the way.

**Adding an MCP server.** The server's JSON holds a token and sits in a file named `server.json`. Before starting a session, the developer pipes it in:

```bash
cat server.json | claude mcp add-json <name> -
```

The final `-` makes the command read the JSON from stdin, which keeps the token off the command line. The developer does this in an ordinary shell because that form is not available inside a Claude Code session.

**Installing the GitHub app.** In a session, the developer runs `/install-github-app`. Its repository, secret and API key steps now use the standard list and keys, with shorter messages, a spinner and clearer errors. Before the command changes the repository, it asks for confirmation.

**Committing.** The developer asks Claude to commit the work. On newer models and in PowerShell, this release tells Claude not to commit files that likely contain secrets.

**Leaving a worktree.** The work was done in a git worktree that may still hold unsaved work, so the `ExitWorktree` tool asks before removing it. Had the session been in don't-ask mode, or had nobody been able to answer, the removal would have been refused unless an allow rule, auto mode or bypass permissions mode allowed it.